**Q: What's the call to create a memory store for Claude Managed Agents? We have Python, TypeScript and Go services.**

A memory store is a workspace-scoped collection of text documents that persists across sessions, and the feature is in public beta. In Python, pass a `name` and a `description`:

```python
store = client.beta.memory_stores.create(
    name="User Preferences",
    description="Per-user preferences and project context.",
)
print(store.id)  # memstore_01Hx...
```

The returned `store.id` starts with `memstore_`. The TypeScript SDK uses camel case, `client.beta.memoryStores.create({...})`, and the Go SDK uses `client.Beta.MemoryStores.New(ctx, ...)`. The SDK sets the `agent-memory-2026-07-22` beta header on memory store calls automatically. Write the description for the agent, since it is passed along to tell the agent what the store contains.